Building shift rosters for a bakery chain is the job of an agent on the Claude API. The rosters are brief, yet each run bills for long stretches of thinking and many availability lookups. The agent clears its eval comfortably, and the developer is tempted to jump to a much cheaper model.

When thinking and tool calls dominate spend and the eval has headroom, the moves come in this order:

1. Lower `effort`.
2. Check whether a newer model exists in the current tier.
3. Drop one model tier, then sweep `effort` again on the new model.

Each reduction is a direct trade of capability for cost. The developer therefore steps down one notch at a time, re-runs the eval, and reads pass rate together with cost per task. A step that saves money but gives back accuracy is reverted.